**Where a `.claude.json.corrupted` file comes from**

A file in `~/.claude/backups/` named `.claude.json.corrupted.` followed by a timestamp is a copy that Claude Code made. It holds the contents of `~/.claude.json` from a moment when Claude Code was unable to parse that file, so the broken version can be found there afterwards. The full path has the form `~/.claude/backups/.claude.json.corrupted.<timestamp>`. Claude Code's name for the problem that triggers this copy is Configuration error.